Planning a prompt layout for a film-production scheduling assistant, a developer lists five things worth reusing: tool definitions, house instructions, the script breakdown, the weekly call sheet and the running chat. The plan pins the first four by hand and lets the API follow the chat.

That adds up to one too many. A Claude Messages API request has 4 cache breakpoint slots, each breakpoint marking the end of a prompt prefix to cache. Automatic caching, enabled by a top-level `"cache_control": { "type": "ephemeral" }`, occupies one slot for the breakpoint it puts on the last cacheable block. At most 3 explicit block-level breakpoints fit beside it, and a fourth triggers a 400 error.

Dropping one marker solves it. Because a cached prefix runs through `tools`, `system` and `messages` in that order, a breakpoint on the house instructions in `system` also covers the tool definitions before it.